Add a Skill, measure whether the correct Skills still get selected, and repeat until the results get worse. That point of decline is where an enterprise should stop growing the group of Agent Skills that Claude has loaded together. The measurement matters because Skill names and descriptions compete for attention in the system prompt. The quantity being tracked is recall accuracy, and the instrument for tracking it is the organization's own evaluation suite.